Besides fixing the page order of its DOCX earnings update, the earnings-analysis skill in anthropics/financial-services specifies three further elements for Claude to include. All 8-12 charts generated in the previous phase are to be embedded throughout the report. The document gets between one and three summary tables. It also needs a complete sources section in which the references are clickable hyperlinks. These requirements are the last three items in the Step 13 list of key steps.